After a merger, an online-course company runs one tutoring bot on Amazon Bedrock through `bedrock-runtime` and another on Microsoft Foundry. An engineer wants both to shrink a semester-long chat into a summary at the end of each unit and wonders whether one cloud will be left out.

Neither is. On-demand compaction, where an application sends the `compaction` parameter and Claude returns a summary, is offered in beta on the Claude API, Amazon Bedrock, Claude Platform on AWS, Microsoft Foundry, and Claude Models on Google Cloud in both the Anthropic managed and Google managed forms. The beta is named `compact-2026-09-04`.

The `bedrock-runtime` bot has one extra condition. There the feature, also in beta, is reached through the InvokeModel API, and the beta has to be sent inside the request body.